A data analyst on a freshly updated Ubuntu laptop wants to script Claude Code from Python. She types `pip install claude-agent-sdk` in her terminal and gets back `error: externally-managed-environment` instead of a working package.

The cause is where she is installing. On recent Debian, Ubuntu, and Homebrew Python installs, running `pip install` against the system Python fails with that error. The Python Agent SDK, published as the `claude-agent-sdk` package, should be installed into a virtual environment. She creates one in a folder called `.venv`, activates it, and then runs the same install command again:

```bash
python3 -m venv .venv
source .venv/bin/activate
pip install claude-agent-sdk
```

With the environment active, `pip` installs into `.venv` rather than into the system Python that rejected her first attempt.